Three Claude Sonnet prompting guides from Anthropic cover these areas, among others:

- **Claude Sonnet 5**, versus Sonnet 4.6: response length, tool use triggering, literal instruction following, and design and frontend defaults.
- **Claude Sonnet 5.5**, versus Sonnet 5: initiative and scope, running without up-front thinking, JSON output on reasoning tasks, tool use in chat, tool-call handling, and complex visual inputs.
- **Claude Sonnet 5.6**: reducing thinking, unrequested changes, research and long agent tasks, computer use, progress updates and reports, system prompt rules, and formatting instructions.